A freelance developer has been hired to connect a client's event site to Zoom, and she wants one list showing which permission names go with which Zoom API calls. She finds it in the Zoom plugin for Claude, a partner-built plugin in Anthropic's GitHub repository anthropics/knowledge-work-plugins. The file is `skills/oauth/references/classic-scopes.md`, inside `partner-built/zoom-plugin`.

That reference lists Zoom's classic OAuth scopes, the named permissions an app requests, grouped under product headings such as Account, Billing, Calendar, Zoom Events and Zoom IQ. Each scope has a one-line description followed by its "Associated APIs". The file credits https://developers.zoom.us/docs/integrations/oauth-scopes/ as its origin. To use it, she looks up the API she plans to call, such as List tickets, and notes the scope it appears under, which here is `zoom_events_tickets:read` or `zoom_events_tickets:read:admin`.